**Which tau2-bench sweep output to show the user**

At the end of a tau2-bench sweep, the user should be pointed to a single file rather than to the PNG plots, which exist to be embedded in other places. That file stands alone because its three plots are inlined as base64 next to a data table. In the eval-audit-and-sweep skill that Anthropic wrote for the "Picking the Right Model" workshop, the file is `sweep_report.html`, emitted by `plot.py`.